A newsletter platform builds a "send to all subscribers" tool for its drafting agent and requires a person's approval before it runs. The tool's script and mail credentials sit on the same machine where the agent runs shell commands. During review, a colleague asks whether the approval rule covers a shell command that reads those credentials.

It doesn't. In Claude Managed Agents (beta), a permission policy decides one thing: whether the model's call to a tool runs. With a self-hosted sandbox, the policy can't stop other code on the worker's host from going straight to a custom tool's code or credentials. The agent's own `bash` commands count as such code, so a command could reach the script without a call to the send tool ever being made.

The fix is placement. A custom tool that needs `always_ask` or `auto` should be served from a process that the sandbox can't reach.